**How Blank Metal Schedules a Client Meeting with Claude Cowork**

Claude Cowork is Anthropic's product for non-technical knowledge work: it gives Claude access to a user's local files and lets it complete tasks autonomously. At the engineering firm Blank Metal, Chief Revenue Officer Elli Rader used it to automate scheduling. Finding availability had cost the team at least an hour a day, spent manually cross-referencing a locked-down Microsoft calendar against Google Calendar.

The procedure, as Rader described it to Anthropic, now runs this way:

1. A team member types a single prompt naming who is needed and the client.
2. Claude automatically puts holds on everyone's calendars.
3. Claude returns a bulleted list of availability, which the team member pastes into an email.
4. The client chooses a time, and the team tells Claude.
5. Claude finalizes that time, invites the client, adds a Zoom line and deletes all the other holds.

The automation did not begin in its present form. Rader started it as a task in Cowork. After a couple of weeks it began giving her errors, and she said Claude suggested turning it into a project, which she did.

Asked why Cowork serves as an operating layer, Rader said it is a workspace and not just a chat window. She pointed to connectors for Salesforce, Slack and M365, which meant Claude could operate inside actual business workflows; to skills, which let solutions be packaged and shared org-wide; and to the Excel and PowerPoint add-ins. The question her firm keeps asking is whether the model can operate inside the workflows people already live in or creates another context switch.